An archive digitization project asks Claude to work out who wrote a set of unsigned letters by reading thousands of scanned pages. Early runs settle on the first plausible author and leave no record of the alternatives.

For complex research, Anthropic recommends prompting Claude to follow a structured method, and offers this sample:

```text
Search for this information in a structured way. As you gather data, develop several
competing hypotheses. Track your confidence levels in your progress notes to improve
calibration. Regularly self-critique your approach and plan. Update a hypothesis tree or
research notes file to persist information and provide transparency. Break down this
complex research task systematically.
```

The prompt asks for rival explanations, recorded confidence, repeated self-review and a persistent notes file. This helps Claude move through large document collections methodically and critique its findings as it goes, while the notes let archivists see the candidates considered.